Reviewing a pull request that touches several folders, a tech lead wants to tell his team which rollout step each edit calls for. The code comes from riv2025-long-horizon-coding-agent-demo, Anthropic's archived AWS re:Invent 2025 demo, whose CLAUDE.md sorts changes by whether they need a Docker image rebuild or a CDK deploy, the step that updates the AWS infrastructure stack.

An image rebuild, with no CDK deploy, is required for changes to:

- `prompts/` (the build plan and system prompt)
- `claude_code.py` or `bedrock_entrypoint.py`
- `src/*.py`
- `frontend-scaffold-template/`

The reverse holds for `infrastructure/lib/claude-code-stack.ts`, the stack that defines ECR, S3 buckets, CloudFront distributions and IAM roles. Editing it requires a CDK deploy, run with `make deploy-infra`, and no image rebuild. A pull request that edits both `claude_code.py` and the stack file therefore needs both steps.